**Python per-session entrypoint: `EnvironmentWorker.handle_item()`**

In Claude Managed Agents (beta), `handle_item()` on the Python SDK's `EnvironmentWorker` services one already-claimed work item. It forms the entrypoint of a self-hosted image that runs one sandbox per session. The client is opened with no credential, since the worker authenticates with the per-session work secret. SIGINT and SIGTERM cancel the task, and the resulting `CancelledError` is suppressed.

```python
import asyncio, contextlib, signal
from anthropic import AsyncAnthropic
from anthropic.lib.environments import EnvironmentWorker


async def main() -> None:
    async with AsyncAnthropic() as client:
        task = asyncio.create_task(EnvironmentWorker(client, workdir="/workspace").handle_item())
        loop = asyncio.get_running_loop()
        for signum in (signal.SIGINT, signal.SIGTERM):
            loop.add_signal_handler(signum, task.cancel)
        with contextlib.suppress(asyncio.CancelledError):
            await task


asyncio.run(main())
```